**Q: A Claude model/effort cell barely cleared my quality floor in one eval run. Can I make it the new cost to beat?**

Not on one run. In the cost walk over Claude model tiers and effort levels, the incumbent is the passing cell whose cost, c*, decides which other cells get probed. Promotion near the floor requires n >= 2. Compare the cell's margin over the floor with your noise bar, the noise measured from repeated baseline runs. If the margin falls inside it, run the cell a second time and leave c* unchanged until that result is in. In one replayed migration, a medium-effort cell passed by one point, inside the noise bar, which is precisely the case for a rerun.